With the signing date approaching, a partner at a small fund has dozens of open requests and a seller who has gone quiet on a few of them. The `dd-checklist` skill in the private-equity vertical plugin of Anthropic's anthropics/financial-services repository closes with four notes that apply to her position.

It tells Claude to prioritize P0 items that are gating to LOI (letter of intent) or close, meaning those milestones depend on them. It tells Claude to flag items where the seller is slow to respond, because slowness may indicate issues; the skill treats this as a possibility, not proof. Claude should also cross-reference the contents of the data room, where the seller's documents are collected, against the checklist to identify gaps. Finally, the checklist is to be updated as diligence progresses, since the skill calls it "a living document".